The memory tool's ZDR (zero data retention) status on Claude Platform is eligible, with one limit: restrictions apply to Covered Models. The tool lets Claude 4 and later models store files across conversations, and that storage is client-side, located in the developer's application. As a result, the developer controls data retention for the stored memories.